**Q: If I export my own data from my company's Claude organization, do I get the documents I uploaded? And what about my teammates' conversations?**

Neither is included. When an Owner or Primary Owner has turned on "Allow members to export their own data," each member's export covers that person's own chats only, so nothing from your teammates' conversations appears in yours. The export also leaves out the contents of uploaded files. If you attached a report to a chat and asked Claude about it, the chat is covered but the report's contents are not.

You start the export from Settings > Privacy in Claude on the web or Claude Desktop.